**Q: Using the Anthropic Python SDK, where in a Claude response do I find which function Claude wants and the arguments for it?**

Look in `response.content` for a block whose type is `tool_use`. That block is Claude's structured call, and it carries three things you need: `id` identifies the call, `name` is the tool being called, and `input` holds the arguments. Given a `response` from `client.messages.create`:

```python
import json

tool_use = next(block for block in response.content if block.type == "tool_use")
print(f"Claude called {tool_use.name} with {json.dumps(tool_use.input)}")
```

For a weather tool this prints something like `Claude called get_weather with {"location": "San Francisco, CA"}`. Hold on to `tool_use.id`, because it becomes the `tool_use_id` of the `tool_result` you send back. Since `next()` returns only the first match, iterate instead if the response contains several calls.